Lucía, a web developer trying her first iPhone project, installs Xcode and asks Claude to run the starter app. A panel beside the chat in Claude Code Desktop says no simulators were found, and she wonders whether Xcode failed to install.

It didn't. The panel is the iOS Simulator pane (public beta on macOS), and this message means Xcode is installed but has no iOS simulators to list. The pane itself shows the setup steps to follow, and it checks each one off as it completes, so Lucía can work down the list and see her progress there.

If she'd rather add the missing piece by hand, she can download the iOS simulator runtime from Xcode's settings or run `xcodebuild -downloadPlatform iOS`.